`server/src/vizTools.ts` is the only place where the copilot-kit-ag-ui quickstart defines the contracts of its visual tools, the chart tools that its Claude Managed Agent can call. The agent definition in `agents/financial-assistant.md` does not put these tools on the agent. Instead, the `@ag-ui/claude-managed-agents` adapter registers them on each session as tool overrides, merged with the agent's own toolset. As a result, changing a tool contract never requires re-provisioning.